Not every custom tool request from an agent in Claude Managed Agents should be run as soon as it arrives. Matching on event type and tool name alone would also execute calls marked `'ask'` or `'deny'`, which call for separate treatment. Only `'allow'` means that the host process can go ahead and make the call. That value is read from the `evaluated_permission` field of each `agent.custom_tool_use` event on the session's stream.